Two copies of the same generated GIF can look identical yet disagree on byte count and checksum: one sits in the code execution container, and the other was downloaded through the Files API on the Claude API. The visible content was not altered. The downloaded copy holds a few extra kilobytes in its metadata, and those bytes are the signed manifest known as a C2PA Content Credential, added to supported image, video, and audio formats.